**Reply to a colleague: can we keep customer attribution entirely on AWS?**

Hi Dana,

You asked whether we can register our end customers with Claude without leaving AWS, given that our requests go through Amazon Bedrock. We can, though not through Bedrock itself.

The records we need are user profiles: one per customer, each with a `uprof_` ID that we send on that customer's requests. They are created with `POST /v1/user_profiles`, and Bedrock has no such endpoint. Neither do Vertex AI and Microsoft Foundry. For all three, profiles are created in a Claude API organization. Bedrock and Vertex AI have a second choice, an organization on Claude Platform on AWS, and that is the one that fits your request.

Before you commit, consider the Foundry pilot. Claude Platform on AWS is given as an alternative for Bedrock and Vertex AI traffic only. Profiles for Foundry come from a Claude API organization, and attribution there works only for deployments hosted on Anthropic.

Whichever organization holds the profiles, plan around these Bedrock conditions. Our AWS account must be linked to that organization before we send a single ID. The ID goes in a top-level `user_profile_id` body field that only some models and endpoints take, and it can produce a 400 on the others, so check each one that we call. Finally, don't read a successful response as confirmation that the ID matches a profile, because on Bedrock it isn't one.

Sam